The helper library of an error-monitoring service crashes the moment a bug-triage agent's script loads it, saying that the key is malformed. The same key works on the developer's laptop, and no request ever left the sandbox.

Claude Managed Agents never places a vaulted secret in the sandbox. An `environment_variable` credential shows up there as an opaque placeholder, and the real value is substituted at egress, meaning after the request has left. A client that validates the credential's format locally, such as a CLI that checks that a key starts with `sk-`, inspects the placeholder and may fail at startup. Rejection before any network call is the telltale sign.

When vault credentials don't fit, register a custom tool. The agent emits `agent.custom_tool_use`, and if the call is allowed, the developer's application, which holds the key, makes the request and returns `user.custom_tool_result`.